**The summary of a Deck Check Report is just one total issue count, correct?**

No, the total is only the first line. In the template used by the ib-check-deck skill, part of the Pitch Agent plugin in Anthropic's anthropics/financial-services repository, the Summary section also breaks the count down by severity. Critical covers number mismatches and factual errors, Important covers narrative-data alignment and language, and Minor covers formatting. The template shows it like this, with X standing in for each count:

```markdown
## Summary
- Total issues: X
- Critical: X (number mismatches, factual errors)
- Important: X (narrative-data alignment, language)
- Minor: X (formatting)
```